**Once we link billing in Kilo by Anaconda, does our Anthropic commitment cover the whole thing, subscription included?**

No. Linked billing in Kilo by Anaconda, which is in beta and open to Claude Platform organizations that Anthropic bills directly, covers the Claude usage. For that usage you can draw on an existing Anthropic commitment or pay as you go, but some credits can't be used. Any subscription that Kilo by Anaconda itself charges is billed separately, so it would not appear as part of the Claude usage that Anthropic bills you for.